**claude.ai: package sources open to Agent Skills**

On claude.ai, the code execution environment that runs Agent Skills can reach three outside sources. It can install packages from npm, install packages from PyPI, and pull from GitHub repositories. These abilities belong to the platform and not to the Skill, so they do not travel with it. The same Skill used through the Claude API has no network access and cannot install packages at runtime.